**Deciding whether an existing Activity Feed reader needs changes for Security posture**

Security posture activities record changes to attestations, which are a person's recorded statements about security controls (recommended settings or practices). They appear in the Compliance API Activity Feed, `GET /v1/compliance/activities`, with the type `org_security_control_attestation_updated`, for organizations that have them. If you already pull from this feed into a security information and event management (SIEM) system, three questions tell you how much work remains.

**1. Does your request filter them out?** A reader that takes the whole feed is receiving these activities now. The exception is a request whose `activity_types[]` filter leaves this type out. With no such filter, delivery needs no change, and two checks remain: how unfamiliar values are handled, and whether late activities are caught.

**2. What happens to values your handler has never seen?** It should pass them through, whether the unfamiliar item is an activity `type` or a field value. Fix any handler that discards them.

**3. Does the reader ever look backward?** A Security posture activity can become queryable after the feed's usual 1-minute indexing lag, carrying a `created_at` already in the past. If the reader only moves ahead, it needs two additions, and it needs both:

- A re-read of a fixed 4-hour look-back window on every run.
- The same read once a day with a 15-day window, which also reaches an activity that becomes queryable up to 14 days after its `created_at`.

These windows overlap from run to run, so deduplicating on the activity `id` is required.

A reader that has no excluding filter, forwards unknown values, and performs both re-reads is covered on all three counts.